Header names and values meant for all of a client's Claude API requests are collected in a plain string-to-string dictionary in C#. An entry pairs a name with its value, for instance `["anthropic-workspace-id"] = "wrkspc_..."`. The Anthropic C# SDK sends the entries with each request once the dictionary is assigned on the `ClientOptions` given to the client, under the property `ExtraHeaders`.

```csharp
var headers = new Dictionary<string, string> { ["anthropic-workspace-id"] = "wrkspc_..." };

AnthropicClient client = new(new ClientOptions { ExtraHeaders = headers });
```